**Q: Why are the answers in my Claude eval results so long? I only wanted the solution.**

Look at the prompt template. The starter prompt in the Claude Academy course "Building with the Claude API" is deliberately bare:

```python
prompt = f"""
Please solve the following task:

{test_case["task"]}
"""
```

It contains no formatting instructions, so nothing tells Claude what shape or length the answer should have. With a prompt like this, the responses tend to be more verbose than you need, as the course's own eval results show. The fix is to iterate on the prompt: refine it with specific formatting instructions, run the evaluation again and inspect the new outputs. In the course's Python pipeline, the template sits inside the `run_prompt` function.